To have a federated workload billed and rate limited under a particular workspace, point its Workload Identity Federation rule on Claude Platform at that workspace. Tokens minted under the rule then fall under the workspace's quota, billing and rate limits. Confirm first that the rule's target service account belongs to the workspace as a member, and note that a workspace from a different organization is not allowed. The workspace's `wrkspc_...` ID goes in the rule field `workspace_id`.